A sailing school's exam-prep tutor has two shortcuts in how it assembles conversations. It tucks the knots handbook into one of Claude's own past turns, and it pastes passages that still carry their source references into the student's turn. After an upgrade, both kinds of request come back rejected.

Claude API version `2026-10-21` added two 400 errors to the Messages API that match these shortcuts. The first applies when a `document` block is placed directly in an `assistant` message. The second applies when a `text` block with a non-empty `citations` array is sent in a `user` message. Wrapping that `text` block inside a `search_result` block does not avoid the error, because the rule covers both the direct and the nested case.

The developer takes the handbook's `document` block out of the `assistant` message and strips the `citations` entries from `text` blocks bound for `user` messages.